**Where credentials live in Claude Managed Agents (PHP SDK)**

Claude Managed Agents, reached in PHP through the beta namespace `$client->beta`, keeps the description of an MCP server apart from the secrets needed to call it. An agent is a persistent configuration of model, system prompt and tools. It names an MCP server by `name` and `url` and carries no authentication for it. The secrets go in a vault, a container of credentials for MCP server URLs, and a session brings the two together when it is created.

A vault is made with `$client->beta->vaults->create`, which takes a `displayName` and `metadata`. In the example below, the metadata ties the vault to a user record in the developer's own application. The returned ID begins with `vlt_`.

```php
$vault = $client->beta->vaults->create(
    displayName: 'Alice',
    metadata: ['external_user_id' => 'usr_abc123'],
);

$session = $client->beta->sessions->create(
    agent: $agent->id,
    environmentID: $environment->id,
    asyncTools: ['type' => 'enabled'],
    vaultIDs: [$vault->id],
);
```

The `vaultIDs` argument is an array of the vaults whose credentials cover the MCP server URLs that the agent declares. Credentials are added to the vault in a separate call, `$client->beta->vaults->credentials->create`.

GitHub shows a second kind of secret. When a session mounts a GitHub repository as a resource, the GitHub MCP credential still belongs in a vault listed in `vaultIDs`, but the `github_repository` resource entry includes an `authorization_token` of its own. A session that both mounts a repository and uses the GitHub MCP server therefore supplies authentication in two places.

Archiving a vault takes only its ID: `$client->beta->vaults->archive($vault->id)`. These examples need PHP SDK 1.0.0 or later.